**Q: What does the value of `managedMcpServers` look like for Claude Desktop on 3P? One object per key?**

It's a JSON array, with one entry for each MCP server you deploy to users' devices:

```json
[
  {
    "name": "internal-search",
    "transport": "http",
    "url": "https://mcp.example.corp",
    "oauth": true,
    "toolPolicy": { "search": "allow", "delete_document": "blocked" }
  },
  {
    "name": "ticketing",
    "transport": "http",
    "url": "https://tickets.example.corp/mcp",
    "headersHelper": "/opt/corp/bin/corp-sso-token",
    "headersHelperTtlSec": 900
  }
]
```

The first entry uses OAuth, allows the `search` tool, and blocks `delete_document`. The second gets its request headers from a headers helper, an executable that prints them, and treats them as valid for 900 seconds. That `headersHelper` path suits macOS and Linux; Windows devices need a full Windows path with its drive letter. You deliver the key through MDM or a bootstrap server.